**`betas` in `anthropic_beta_memory`**

`betas` is an optional List of String argument on the `anthropic_beta_memory` data source, which reads a memory from a memory store in the Anthropic Terraform provider. Its entries are sent in the `anthropic-beta` header. They are additions: the data source always sends `agent-memory-2026-07-22` in that header, and it also sends the values from the provider's own `betas` setting.

```hcl
data "anthropic_beta_memory" "example" {
  memory_store_id = "memstore_..."
  betas           = ["..."]
}
```